`with()` and setters such as `withAllowedCallers()` take either an enum case or its value in v1 of the Claude PHP SDK, the version for API version `2026-10-21`, just as they did before. What they store has changed: v1 keeps the case's value, matching what the property types already declare. Earlier versions held on to the case exactly as passed.

```php
$tool = CodeExecutionTool20250825::with(allowedCallers: [AllowedCaller::DIRECT]);
// $tool->allowedCallers holds AllowedCaller::DIRECT->value
```